**Disk, bytes or string: how do I pick the format when I pull a skill's output file with Claude's Python SDK?**

You choose after downloading. `client.files.download(...)` in the Files API returns a content object with one method for each format:

```python
file_content = client.files.download("file_011CNha8iCJcU1wXNR6q4V8w")

file_content.write_to_file("output.txt")   # save to disk
# or: data = file_content.read()           # bytes in memory
# or: body = file_content.text()           # text in memory
```

Both `read` and `text` are methods, so keep the parentheses: `file_content.read()` and `file_content.text()`. Your file qualifies because a skill made it. Only files created by skills or the code execution tool are downloadable, and user uploads are not. `client.files` takes no beta header and needs Python SDK 0.124.0 or later. Amazon Bedrock and Google Vertex AI don't offer the Files API.